**Q: How can Claude bring a footer link into view in my browser without wheel-scrolling over and over?**

With an element reference, `scroll_to` does it in one call. This member of the Claude API's browser use tool (`browser_toolset_20260801`) takes `target: RefTarget`, a reference such as `ref_2`, and scrolls that element into view. The other option, `scroll`, works at a viewport position instead: its `target` is a `CoordinateTarget`, and `scroll_direction` is `"up"`, `"down"`, `"left"`, or `"right"`. Its optional `scroll_amount` counts scroll-wheel notches, from 1 to 10, and is 3 when omitted. That range is described to Claude but isn't enforced by the API, so the application code that runs your browser should validate it.